Slow replies keep hitting a hotel group's guest-messaging tool, which reaches Claude through Microsoft Foundry. The developer cannot tell which guest conversation caused which delay, and his manager is already talking about a concierge agent on Managed Agents.

For today's problem, OpenTelemetry tracing is the answer. A trace is the full record of one request through a system, a span is one step in it, and each Claude request can appear inside the application's own traces, linked to the user or feature that sent it. On Microsoft Foundry, Messages API tracing is available on any model.

The concierge plan needs a second look, because Managed Agents is not among the APIs listed with OpenTelemetry support on Microsoft Foundry. It is listed on the Claude API, Claude Platform on AWS, and Claude Models on Google Cloud (Anthropic managed).